Lite reports in the `/claude-api hillclimb` workflow provide links to each trace file, the per-case JSON record of a Claude app's conversation, and skip artifact rendering altogether. Input attachments, output attachments and fenced `html`, `svg` or `json` blocks are all left unrendered. The user and the analyzer, which reads transcripts between rounds, open the files named in `ref` directly from their paths. Every `ref` should therefore stay relative to the flow root.